Claude Code can write its own mods, the small TypeScript functions that hook into what it does and change its behavior. According to Anthropic, a user can ask Claude Code to write one, and Claude Code can then install that mod and hot reload it in the user's session.